**Image deletion and training use on Claude Platform**

Image deletion is not available for images sent to Claude, with one exception: an image uploaded through the Files API can be deleted in the Files API. How long images are kept is covered by the API and data retention terms, and Anthropic's privacy policy explains how uploaded images and other data are handled. Anthropic does not use uploaded images to train models.